Compiling firmware at a drone maker depends on a custom toolchain and a huge build cache that sit on machines inside the company's cloud network. The developer wants an agent to run builds right there rather than recreate the setup somewhere else.

A self-hosted sandbox in Claude Managed Agents (beta) fits this. The agent loop runs on Anthropic's orchestration layer, while tool execution, meaning bash commands, file operations and code, takes place in your own infrastructure or VPC.

The setup uses this configuration:

```
config: {type: "self_hosted"}
```

It also uses the `ANTHROPIC_ENVIRONMENT_KEY` and a worker on your side. There are two ways to run the worker: call `EnvironmentWorker.run()` from the SDK, or use the `ant` CLI:

```
ant beta:worker poll
```

The drone maker would start that worker on a build machine where the toolchain and cache are already installed.